Planning a weekend prototype, a freelance developer starts sketching tables for conversations and messages, then wonders whether an agent chat app needs them at all. The assistant-ui quickstart built on Claude Managed Agents, in Anthropic's claude-quickstarts repository, has no database anywhere, because Managed Agents sessions already are one.

Two assistant-ui runtimes connect the interface to those server-side sessions. `useExternalStoreRuntime` takes the folded message array, which the quickstart's reducer (`lib/managed-agents/reducer.ts`) produces from a session's event log, and that becomes the thread on screen. `useRemoteThreadListRuntime` takes the session list, and that becomes the sidebar of conversations. So the transcript comes from the session's events and the list of chats comes from the list of sessions, leaving nothing for the freelancer's planned tables to hold.